The `generate-changelog` command, defined in `.claude/commands/generate-changelog.md` in the anthropics/claude-agent-sdk-python repository, restricts the tools it uses with one line in its frontmatter, the settings block at the top of the file:

```yaml
allowed-tools: Edit, Bash(git add:*), Bash(git commit:*)
```

Three entries appear on that line. `Edit` permits file edits, `Bash(git add:*)` permits `git add` shell commands, and `Bash(git commit:*)` permits `git commit` shell commands.